**"See page 22": which count is meant?**

A prompt that names a page has to pick a numbering. When working with a PDF through the Claude Messages API, take the number from your PDF viewer while the page in question is on screen. If the viewer reads 22 at the diagram you care about, the text block should ask about page 22. These viewer-displayed values are called logical page numbers, and using them is recommended for optimal results with PDF support.